A newsroom's fact-checking agent has logged token totals for a representative set of stories. Most are modest and a few are long. The developer is tempted to use the average as the allowance for future jobs.

For a Claude task budget, the recommended starting point is the 99th percentile of measured per-task token spend. A task budget is an advisory token total for a full agentic loop, in beta on the Messages API for supported models such as Claude Sonnet 5.6, with the `task-budgets-2026-03-13` header. Suppose the newsroom's 99th percentile comes to 90,000 tokens. In Python, the first setting would be:

```python
output_config = {"task_budget": {"type": "tokens", "total": 90000}}
```

That number is only a start. The developer then checks how Claude Sonnet 5.6's behavior changes with the budget in place and adjusts `total` up or down.